# Pre-flight checklist for a new CA on a Claude Enterprise MCP tunnel

An MCP tunnel's certificate authority (CA) must be replaced by its operators, because the tunnel stack has no renewal for it and an expired CA makes requests fail. Tick every item below before the first change, whichever replacement procedure you use.

**Situation**

- [ ] If a credential leaked, the guidance on when to respond to a leak has been checked.
- [ ] The tunnel's page in claude.ai has a **Connect tokens** section and shows neither a **Beta** badge nor a **Beta token**. Failing this check means the tunnel dates from the research preview, and the upgrade guidance for those tunnels must be read first.

**Tools**

- [ ] A terminal with OpenSSL 3.
- [ ] Access to each install of the tunnel.
- [ ] For `helm upgrade`, the chart version and digest from your records, or a recovered digest.

**People and capacity**

- [ ] An Owner or Primary Owner is available.
- [ ] That person has opened the tunnel from **Organization settings > Tunnels** (https://claude.ai/admin-settings/tunnels) and counted the unrevoked entries under **Certificates**. A tunnel holds at most two CAs, and an expired one keeps its place until it is revoked.
- [ ] If setup created your CA, the stored copy stays untouched until there is room for its successor.

**Conventions, unless a step states otherwise**

- [ ] Helm commands assume `values.yaml` and the name `mcp-tunnel`. An install with a different name uses that name in every step and command.
- [ ] Docker Compose commands run in the install's deployment directory.
- [ ] Argo CD and `kubectl apply` users, Kustomize included, follow the Helm instructions wherever their tool has none of its own.